**`"io.modelcontextprotocol/serverInfo"` in MCP 2026-07-28**

`"io.modelcontextprotocol/serverInfo"` is a key in the `_meta` of a Model Context Protocol (MCP) 2026-07-28 result. It identifies the server software producing the response, using an `Implementation` object in which `name` and `version` are required and other fields are optional. Servers SHOULD include it on every response unless specifically configured not to. The server reports the value itself and the protocol does not verify it. It is intended for display, logging and debugging, so clients SHOULD NOT use it to change their behavior and SHOULD NOT rely on it for security decisions.